A security team may want to plug a classifier that it built into the safety checks on its Claude traffic. That option is unavailable in Enterprise Frontier Safeguards, the beta program in which safety data goes to storage the customer owns. The checking is performed by Anthropic's automated safety monitoring, and customer-supplied classifiers cannot be added to it.